# Comparing the Four Agent Skills for K-12 Teachers

The GitHub repository anthropics/k12-teacher-skills includes four skills. They differ mainly in whether they start from a lesson that already exists and in what they hand back to the teacher.

| Skill | Works from | Produces |
|---|---|---|
| `k12-lesson-plan-creation` | Standards, and optionally the teacher's curriculum | A classroom-ready, standards-aligned lesson plan |
| `k12-lesson-differentiation` | An existing lesson | Tiered versions and adaptations for specific student needs |
| `k12-lesson-prep` | A lesson the teacher already has | A short prep note for the teacher only |
| `k12-check-for-understanding` | A math standard | A formative check of 1–3 items and a teacher guide |

Two of the skills build something new. With `k12-lesson-plan-creation`, alignment to standards is part of the plan, while alignment to a teacher's curriculum is optional. With `k12-check-for-understanding`, the subject is a math standard. Its distractors, the incorrect answer choices, are drawn from documented misconceptions, and its teacher guide routes each response to a next step.

The other two skills both take a lesson that exists already, but they treat it differently. `k12-lesson-differentiation` adapts the lesson itself into tiers for students below, at and above proficiency level, and it keeps the core content consistent from one tier to the next. `k12-lesson-prep` acts as a prep partner: it works through the key student task with the teacher and ends by leaving the brief teacher-only note.